Halfway through a long planning thread, a wedding planner's assistant built on the Claude API with `claude-opus-5-6` starts failing with a 400 error: "The block is bound to a different conversation." Nothing follows about what changed, so the developer has no lead.

The error comes from the prefix check in preserved thinking, which tests whether the content before a thinking block still matches what was there when Claude produced it. The message names the change only where the API can tell. When it names nothing, the developer has to compare the requests directly and find the difference that sits before the block the error names.

Compaction deserves an early look. One known cause is a compaction block sent while the messages it summarizes are still in the history. Resending the same request can't work, because the history still holds whatever the code changed.